Seven tools make up the toolset of a Claude marketplace plugin for questions about US public health across states and counties. One is named `compare`, and the other six are `get_coverage`, `get_current_status`, `get_data`, `get_map`, `get_overview` and `get_trend`. These tools belong to PopHIVE, the plugin whose harmonized surveillance data comes from the Yale School of Public Health.